**My app has a "show reasoning" toggle and a "think longer" slider. Will users flipping these wreck prompt caching on the Claude API?**

The two controls behave differently. If the toggle changes the thinking `display` setting, the cache is unaffected: tools, system prompt and messages are all kept. The same holds when your code starts sending a value that merely equals its default.

The slider is the costly one if it changes `budget_tokens`. A new budget misses the cache for messages, and depending on the model it can miss the tools and system prompt as well. Changing `thinking.type` has the same effect. For planning, treat a change to the type or the budget as invalidating the whole cache, and consider fixing those values for the length of a conversation.